The Anthropic Helm chart installs the MCP tunnel stack on a Kubernetes cluster. The tunnel stack is the software that runs inside a private network and dials in with the tunnel token; until it is running, a tunnel created in the Claude Console carries no traffic. The Helm deployment supports both ways of authenticating to the Tunnels API, programmatic access and the manual flow. MCP tunnels on Claude Platform are in research preview.